**`"$ref": "#"` was accepted. Is that a loophole for recursion?**

*I'm modeling threaded comments, where replies contain replies.*

Don't rely on it. The Claude API accepts a reference to the root schema outside `$defs` and `definitions`, but recursive schemas aren't supported in structured outputs. Request a flat array in which every comment names its parent:

```json
{
  "type": "array",
  "items": {
    "type": "object",
    "properties": {
      "id": { "type": "string" },
      "parent": { "type": ["string", "null"] }
    },
    "required": ["id", "parent"],
    "additionalProperties": false
  }
}
```

Top-level comments can carry `null` as the parent, and your code can rebuild the thread from the pairs. Some rules differ on Claude 5.5 and earlier models.